# How to Write the Tooltips for a Model Picker That Includes Claude Sonnet 5

An internal tool lets staff choose between Claude Sonnet 5 and the current Claude lineup. Each column in the picker needs an accurate tooltip.

**Step 1: Describe thinking.** For Claude Sonnet 5, write "Adaptive thinking, on by default. The model decides how much to think." Do not offer a token-budget field for it. A manual `budget_tokens` value belongs to extended thinking, the mode of earlier Claude models, and Claude Sonnet 5 is listed with adaptive thinking, which `effort` steers.

**Step 2: Show the default effort.** Define it as the default of the `effort` parameter on the Claude API. Show `high` for Claude Sonnet 5 and Claude Fable 5.2, and `medium` for Claude Haiku 5.5, Claude Sonnet 5.6, and Claude Opus 5.6. Mention that Claude Sonnet 5 also defaults to `high` in Claude Code, and that users may choose a level for each workload. If the picker later gains a model for which Anthropic lists no default effort, hide the control, because such a model does not support the parameter.

**Step 3: State the reliable knowledge cutoff.** Explain it as the date through which the model's knowledge is most extensive and reliable.

| Model | Cutoff |
| :-- | :-- |
| Claude Sonnet 5 | January 2026 |
| Claude Fable 5.2, Claude Haiku 5.5 | June 2026 |
| Claude Opus 5.6, Claude Sonnet 5.6 | October 2026 |

Claude Sonnet 5 has the earliest date of the five, which matters to staff who ask about recent topics.

**Step 4: Fill the limits column from code.** The Models API lets the tool query limits and capabilities programmatically, so it can fetch those for `claude-sonnet-5` without storing them in tooltip text.